Claude Tag, which adds @Claude to a channel, can misroute a help request in two ways: it may answer one that should have gone to the owner, or send the owner one it could have answered. In either case, the owner should say so in that thread and ask Claude to update its memory for the channel. Claude applies the correction to later requests.